**What the Decision & Notification Subskill Leaves Behind**

The Prior Authorization Review skill, published in Anthropic's anthropics/healthcare GitHub repository, is a Claude Code skill for health insurance payers. Prior authorization is the payer's review of a provider's request, in which medical necessity is validated against coverage policies. The skill drafts recommendations only, and appropriate professionals must review and confirm them before they become final. Its second stage, Subskill 2 (Decision & Notification), turns the assessment from Subskill 1 into a documented decision.

Two files come out of this stage. `waypoints/decision.json` is the final decision record, and `outputs/notification_letter.txt` (or a `.pdf` version) is the provider notification.

Each file carries its own standard. The letter must be of professional quality, because notification letters go to providers and members. The record has to support a complete audit trail, which the skill asks for so that the decision is defensible. Claude is told not to skip documenting the decision rationale, to include policy references, and to document confidence and quality metrics.

A quality checklist stands between the work and its completion. Four items apply to every request: the final decision is determined, the provider letter is generated, the decision file is created, and all files are written successfully. Three further items depend on the outcome. An approved request needs an authorization number generated. A denied request needs its denial reasons documented. A pended request, meaning one held open until more documentation arrives, needs documentation requests that are specific.